The anthropics/claude-plugins-community repository on GitHub, home of the next-steps prompt-suggestion plugin, is marked deprecated. Its README opens with the warning "This repository is deprecated." and says that the repository will be archived and then deleted. The same notice sends users to claude.ai/plugins to find plugins instead. It also cautions that plugins installed from this marketplace may stop loading and asks users to install them again from claude.ai/plugins.